Ana leads a small data team and has rules that stop Claude Code from running certain shell commands. A teammate turned on Code Mode, the experimental feature in which Claude writes JavaScript that makes tool calls, and Ana wonders whether she needs a new rule syntax for calls hidden inside scripts.

She doesn't. To control tool calls in Code Mode code, she writes `deny` and `ask` permission rules and `PreToolUse` hooks (checks that run before a tool call) under the tool's usual name, such as `Bash` or an MCP tool's name.

One caution applies with or without Code Mode. Bash rules match the text of a command, so Claude can run a denied command in a form that the rule doesn't match. When Ana needs limits that don't depend on how a command is worded, Claude Code's sandboxing is the feature to use.